**Q: My Agent Skills have long instructions. When I list them in a Claude Messages API request, does all of that text get pasted into the prompt up front?**

No, only a summary goes in at the start. Agent Skills are folders of instructions, scripts and resources, and you attach them through the `container` parameter. For each Skill listed there, the system prompt gives the model (for example `claude-opus-5-6`, one of the models that support Skills) its metadata: the name and the description. The full instructions are loaded later, and only when they are needed.

For a custom Skill, `name` and `description` are the fields you write in the YAML frontmatter of `SKILL.md`. Still avoid attaching Skills a request won't use, since unused Skills affect performance.